A Lisbon-based developer of a surf-forecast newsletter agent wants each job limited to roughly twenty in local money, so she sends `"currency": "EUR"`. The request is refused, and a second try with `"amount": "20.00"` is refused too.

Both attempts break the format rules for a Managed Agents budget (beta), the hard spend cap on a session. `currency` must be `USD`, the only supported currency. `amount` must be a whole number of US cents, greater than zero and written as a string. Decimal forms such as `"25.00"`, zero, negative amounts and other currencies all get a 400 error. A $20 cap looks like this:

```json
{
  "budget": {
    "type": "limit",
    "max_list_cost": { "amount": "2000", "currency": "USD" }
  }
}
```

Since the unit is cents, `"20"` would be valid but would mean 20 cents. Any conversion from euros has to happen in her own code.